Claude Tag received two updates in the Claude Code 2.1.296 release of October 9, 2026. The Memory tab on the Activity page added creating, editing and deleting workspace and channel memory files, for members who hold the Claude Tag Admin permission. Claude in Slack also changed its footer, which carries the session link, model and cost: it now appears only on Claude's newest reply in a thread, and the reply before it drops the footer.